**We already have one Idira SWA workload federated to the Claude API. A second one is coming that needs different access. Do I widen the existing rule?**

Leave the current rule alone and create a new federation rule along with a new Anthropic service account. In Workload Identity Federation, a rule matches an Idira Secure Workload Access (SWA) workload by its SPIFFE ID and targets the Anthropic service account that the workload acts as. Keep it to one rule per Anthropic service account, which helps limit which workloads get access.

For the second workload, set the new rule's `subject_prefix` to that workload's full SPIFFE ID and put the new service account's ID in `target.service_account_id`. Then set `ANTHROPIC_FEDERATION_RULE_ID` and `ANTHROPIC_SERVICE_ACCOUNT_ID` on that workload to the new IDs.